`CLAUDE_CODE_PROVIDER_MANAGED_BY_HOST` is set by platforms that embed Claude Code. Where it is set, the host's model configuration takes precedence over managed model settings. One managed setting is treated differently: `availableModels`, the allowlist that restricts which models users can select. A managed allowlist remains in force on such a platform unless the host supplies an allowlist of its own.